**When the Claude Desktop Code tab rejects your authentication**

If Claude Code in the Claude Desktop app fails to authenticate you, begin at the app menu: sign out, then sign in again, which resolves the problem more often than any other step. Next, verify that you hold an active paid subscription (Pro, Max, Ultra, Team, or Enterprise), and look at your proxy settings and internet connection. These checks cover authentication failures in the **Code** tab generally, including the message `Error 403: Forbidden`.